# Will introducing a `thinking` object switch thinking on?

An integration that has never sent a `thinking` parameter can still receive the Claude API's 400 "The block is bound to a different conversation." Its developer may worry that adding the parameter alters how Claude responds. On models with preserved thinking, `claude-fable-5-2` and `claude-sonnet-5-5` among them, adaptive thinking is what happens when the parameter is absent. Setting `type` to `"adaptive"` and `block_binding.prefix_mismatch_behavior` to `"drop_block"`, under the beta header `thinking-binding-controls-2026-08-01`, therefore introduces only the dropping of invalid thinking blocks and leaves everything else as it was.